**I'm auditing our Claude eval code for noise that our own harness adds between runs. What patterns should I be hunting for?**

Four patterns add run-to-run variance that is unrelated to the system under test:

- **Unseeded randomness** in the setup.
- **Unordered iteration that reaches the model or grader**, such as items from an unordered collection being placed into a prompt or a grader input.
- **Timestamp-dependent paths**, which differ from one run to the next.
- **Stochastic simulators without a fixed seed.**

Any of them can move scores when nothing about the model, prompt or configuration changed. Pin the seeds, sort anything whose order matters, and run with the sampling parameters you intend for production.